Support questions at a board-game rules assistant often start with "what happened to my run?", and the developer answers them by searching old server logs for IDs. Claude Managed Agents (beta) can be asked directly. Each run of an agent is a session, and two GET requests cover the need: `/v1/sessions` lists sessions, and `/v1/sessions/$SESSION_ID` retrieves the details of a single one. In cURL, both use the four common Managed Agents headers, so a shared array keeps the calls short:

```bash
HEADERS=(
  -H "Content-Type: application/json"
  -H "x-api-key: $ANTHROPIC_API_KEY"
  -H "anthropic-version: 2026-10-21"
  -H "anthropic-beta: managed-agents-2026-04-01"
)

# List sessions
curl https://api.anthropic.com/v1/sessions "${HEADERS[@]}"

# One session's details
curl https://api.anthropic.com/v1/sessions/$SESSION_ID "${HEADERS[@]}"
```

The only difference between the two requests is the session ID at the end of the path.